**Q: I've worked with the `except` and `only` filters on `server_tool_results` in the Anthropic Terraform provider. `user_input` has the same four options, doesn't it?**

It doesn't. In the `anthropic_beta_agents` data source, `user_input` has just two nested variants, `all` and `none`, and neither has attributes of its own. The read-only block is located at:

```
items.tools.agent_toolset_20260401.configs.web_fetch.url_sources.user_input
```

It says whether URLs in the text of user messages may be fetched, and it is null when not set, which allows them. Its sibling `server_tool_results`, which covers URLs from `web_search` and `web_fetch` results, has `all`, `except`, `none` and `only`. The `user_input` block has no `except` or `only` variant, so it holds no `tools` list.